**Q: What values does `includeContext` take in MCP sampling? Older code I inherited uses `"allServers"`.**

Three values exist. In a Model Context Protocol (MCP) sampling request, `includeContext` asks the client to attach context information to the prompt:

- `"none"`: no additional context.
- `"thisServer"`: context from the server making the request.
- `"allServers"`: context from all connected MCP servers.

Your inherited code uses a deprecated value, because the `2026-07-28` specification deprecates both `"thisServer"` and `"allServers"`. The field is only a request in any case, and the client MAY modify or ignore it without telling the server. The whole Sampling feature is also deprecated as of that protocol version, and existing implementations SHOULD migrate to direct integration with LLM provider APIs.